**Product spec: a progress panel for workflow runs**

*Goal.* Show users the progress of a workflow run, meaning one execution of a multi-agent program written by their agent through dynamic workflows in Claude Managed Agents (beta, header `managed-agents-2026-04-01`).

*Data source.* The panel follows the session's event stream and does not poll. Requests to retrieve or list the session, its threads and their events count toward the read limit for Managed Agents endpoints.

*Labels.* The server shortens the `name` of a run or phase to 64 characters and its `description` to 256. Size the title and subtitle fields to those lengths, and expect long text to arrive already cut.

*Thread detail.* When a user opens a thread, the panel reads that thread's own stream. A `session.error` of type `model_rate_limited_error` or `model_overloaded_error` is displayed according to `retry_status.type`:

| `retry_status.type` | Meaning | Display |
| --- | --- | --- |
| `retrying` | The server is retrying and the thread is still working | "Working, retrying" |
| `exhausted` | The thread has failed | "Failed" |

*Out of scope.* The platform doesn't expose these to the client, so the panel can't show them:

- the result each thread returns to the workflow
- the tool calls the agent makes to start and manage runs
- the workflow's code

For the last item, the panel can offer an action that asks the agent for the workflow.